**Q: why can't i edit the geo settings on my workspace? using Claude Models on Google Cloud (Anthropic managed), trying out US-only inference and wondering what it costs**

You can't edit them because the workspace's geo settings are read-only on this platform. Data residency, meaning where inference runs, is chosen per request with the `inference_geo` field. A request that doesn't set it gets the default, `"global"`. To run a request in the US only, add this to it:

```json
"inference_geo": "us"
```

US-only inference is billed at 1.1x the price. Since there's no workspace switch, every request that should be US-only has to carry the field, and any request without it stays `"global"`.